**`OTEL_METRICS_INCLUDE_RESOURCE_ATTRIBUTES`**

`OTEL_METRICS_INCLUDE_RESOURCE_ATTRIBUTES` is the Claude Code environment variable that controls whether custom keys from `OTEL_RESOURCE_ATTRIBUTES` appear as attributes on exported OpenTelemetry metrics and events. Its default is true. The custom keys are ones you set yourself, such as `department` or `team.id`, and they are exported alongside Claude Code's other standard attributes, such as `organization.id` and `terminal.type`.